Incident runs of a server-troubleshooting agent cost more than its on-call team expected. The agent loops through dozens of Claude API requests, each repeating the earlier conversation, and the team wants a quick health check.

Prompt caching bills repeated context at the cache-read price, and in agent loops most input tokens should be cache reads. The `usage` object on each response shows the split. In Python, given a `response` from `client.messages.create`:

```python
usage = response.usage
reads = usage.cache_read_input_tokens or 0
other = usage.input_tokens + (usage.cache_creation_input_tokens or 0)
print(reads, other)
```

If `cache_read_input_tokens` is small next to `input_tokens` plus `cache_creation_input_tokens`, two things need checking. The first is that caching is engaged at all. The second is that the prefix, the opening part of the prompt, stays the same between requests.